**Knowing when you've reached the last page of service account workspaces**

*Q: Writing a pagination loop for List Workspaces For Service Account on the Claude API. What does the response look like at the top level, and what's my stop condition?*

The response from `GET /v1/organizations/service_accounts/{service_account_id}/workspaces` has two fields. `data` is an array of `ServiceAccountWorkspaceMember` objects, which describe the service account's workspace memberships. `next_page` is either a string or null. When it is a string, it is an opaque cursor for the next page, and you send it back as the `page` query parameter. When it is null, there are no more results, so that is your stop condition: collect `data` from each response and end the loop once `next_page` comes back as null.